Mergers, subdivisions of an organization, and transfers of control or of substantially all assets can result in propagation of GPL-covered software. In that case each party to the deal who receives a copy gets the licenses that its predecessor in interest had or could give, along with a right to possession of the work's source code, termed the Corresponding Source, provided the predecessor has it or can obtain it with reasonable efforts. The GNU General Public License v3.0 calls such a deal an "entity transaction" in section 10; anthropics/skills carries the text in THIRD_PARTY_NOTICES.md for FFmpeg 7.0.2.